# Where does the data go? Tracing an agent's tools on the Claude Messages API

Following the data explains most zero data retention (ZDR) ratings for agent features in the Claude Messages API. ZDR covers Legacy ZDR and the beta Enterprise Frontier Safeguards ZDR. HIPAA readiness is rated separately and has to be looked up feature by feature.

**Handled on your side.** The computer use tool (`computer` toolset or tool) is client-side, and its screenshots and files are captured and stored in your environment. It qualifies for ZDR and HIPAA readiness. The browser use tool (`browser` toolset) is also client-side: Anthropic does not run its actions or retain page content beyond standard API handling. It qualifies for ZDR, but HIPAA readiness does not cover it.

**Handled by Anthropic within the call.** The advisor model's output from the `advisor` tool is returned in the API response, with nothing stored server-side afterward. The tool search tool (`tool_search`) searches the request's tool definitions in memory per call and stores nothing after the response. Threshold compaction (`context_management`) runs server-side and round-trips its results statelessly through the response. Each of the three is ZDR eligible and HIPAA ineligible.

**Retained under standard policy.** Data from Agent Skills (`/v1/skills`, or `skills` in `/v1/messages`) and from the MCP connector (`mcp_servers`) is kept according to Anthropic's standard policy, so both are rated "No" for ZDR and "No" for HIPAA.

**Research preview.** MCP tunnels (`/v1/tunnels`) is likewise ineligible for both arrangements.

The trace applies to the Messages API only. Claude Managed Agents has no feature eligible for Legacy ZDR or HIPAA readiness, except self-hosted Managed Agents under Legacy ZDR.